**Three questions to ask when a security review does not run**

If an expected in-session security review is missing in Claude Code, three questions cover the usual causes. Is the working directory a git repository? Without one, the end-of-turn and commit reviews do not run. Does the session have Anthropic authentication or a configured third-party provider? With neither, the reviews that call a model are skipped, leaving just the per-edit pattern check. Can Python import PyYAML? If it cannot, `security-patterns.yaml` is ignored and `security-patterns.json` should be used. These are the common skip conditions of the security-guidance plugin, whose diagnostics go to `~/.claude/security/log.txt`.